Priya runs the integrations for a logistics startup. Last spring her team retired an old notification server, but its address is still registered with their Claude organization, and she wants the registration removed rather than left pointing at a machine that is gone.

The Claude API has a method for this, Delete Organization Webhook Endpoint. It removes one organization webhook endpoint and is called with the HTTP verb `DELETE`:

```
DELETE /v1/organizations/webhooks/{webhook_endpoint_id}
```

Priya puts the ID of the old endpoint in place of `{webhook_endpoint_id}`. The feature is in beta, so her request has to carry the header `anthropic-beta: webhooks-2026-10-07`. Anthropic must also have turned organization webhook endpoints on for her organization; otherwise the call returns `404`. Organizations with HIPAA readiness enabled cannot use organization webhook endpoints at all.